Friday is blocked out for moving a florist-delivery chatbot's Claude safety data into the company's own Amazon S3 bucket. On Thursday, the developer wants a go or no-go list.

The work is customer-owned storage in the Enterprise Frontier Safeguards (EFS) beta, which keeps a workspace's Sealed Safety Data in a bucket in your own cloud account. Four things must be in place:

- An Organization Admin in the Claude Console, who gets the setup file and connects the bucket.
- Access to EFS. An organization that has it sees it on the Console's Programs page with a **Configure** button.
- A cloud account for the bucket. Anthropic recommends a dedicated one that holds only this bucket and that no other Anthropic organization has used for customer-owned storage.
- No automation that deletes the bucket, its key, or the roles, since losing one stops the bucket from working.